**Zoom Video SDK in Unity: join and session events misbehaving. What to check?**

The Zoom plugin in Anthropic's knowledge-work-plugins repository addresses this in its "Unity Common Issues" guide, under join/session event issues. Start by verifying that the token is valid. Verify as well the order in which events from the Unity wrapper, the layer that exposes the SDK to Unity, are bound. Then look at the Unity scene lifecycle and ensure that it does not drop handlers that are still active. The guide names those three items, token validity, wrapper event binding order and scene lifecycle, as the checks for this kind of problem.